**Returning output that the model never reads**

Output from a tool that Claude's code invoked goes to the code execution container alone and is not seen by the model. Output from a tool that the model invoked directly is seen by the model. A client using programmatic tool calling (PTC), the Claude API beta `advanced-tool-use-2025-11-20` that lets Claude call tools from code, needs no separate return format for the two cases. In the November 24, 2025 Claude Cookbook tutorial for Python, both caller types (`direct` and `code_execution_20250825`) are answered through the Claude API with one kind of block, the `tool_result`.

```python
tool_results.append(
    {"type": "tool_result", "tool_use_id": tool_use_id, "content": content}
)
```